Searching Apollo's documentation, reading one of its pages in full and consulting the Apollo Connectors specification are three separate jobs, and each has its own tool. Search is handled by ApolloDocsSearch (Docs Search), page retrieval by ApolloDocsRead (Docs Read) and the specification by ApolloConnectorsSpec (Connectors Spec). These three tools are what the Apollo GraphOS Tools MCP server offers to AI coding agents.